**Q: I'm new here and nobody remembers whether our company was ever cleared for Enterprise Frontier Safeguards. Is there a quick way to find out before I fill in a whole application?**

Yes. Open the Programs page in the Claude Console at https://platform.claude.com/settings/programs and look for **Enterprise Frontier Safeguards**. If the page shows it, your company is already eligible, and you can jump directly to step 5 of the application process, called Finish setup.

This check applies on Claude Platform, Claude Platform on AWS, and Claude Models on Google Cloud (Anthropic managed), the platforms where companies apply for this beta program through Anthropic's Verification Portal.